For a personal haiku toy, a hobbyist in September 2024 maintained a tiny relay server whose only job was to pass text from his web page to the Claude API and back. He wanted to delete it and let the page's own code make the call.

That option had existed since August 22, 2024, when Anthropic added support for using the SDK in browsers. The support had to be switched on: the developer set one option when instantiating the SDK, meaning at the point where the code creates it.

```
dangerouslyAllowBrowser: true
```

With `dangerouslyAllowBrowser: true` in the SDK instantiation, browser usage was enabled and the page could call the Claude API through the SDK. On Anthropic's side, the support came from returning CORS headers in the API responses.